# How to set slot timeouts on a Claude Code self-hosted runner

The runner executes Claude Code cloud sessions on your hosts, each in a slot. Self-hosted environments are in public beta on Team and Enterprise plans.

1. **Bound startup.** `--startup-timeout-min <n>` sets how long the runner waits on a child process that hasn't initialized before it releases the slot. The default is 15 minutes, and `0` turns the timeout off.

2. **Free idle slots.** `--release-idle-session-min <n>` is `0`, disabled, until you set it. Inactivity counts once a turn finishes or the session is waiting on the user. A finished background task keeps the session busy for at most the `SELF_HOSTED_RUNNER_BG_RESULT_GRACE_MS` window, and `--hold-idle-file` postpones a release. On v2.1.337 or later, when this limit comes before the startup timeout, the runner can apply it to a resumed session that loads with nothing to run.

3. **Add a backstop.** Some sessions don't count as idle, so also set `--kill-session-after-min`.

```bash
claude self-hosted-runner \
  --startup-timeout-min 20 \
  --release-idle-session-min 30 \
  --kill-session-after-min 480
```

4. **Convert units for environment variables.** The paired variables take milliseconds: `SELF_HOSTED_RUNNER_STARTUP_TIMEOUT_MS=1200000` equals 20 minutes and `SELF_HOSTED_RUNNER_SESSION_IDLE_MS=1800000` equals 30. A flag wins over its variable.

5. **Stay under the maximums.** Every `--*-min` flag stops at 10080 minutes, which is 7 days. `--drain-grace-sec` allows 604800 seconds, also 7 days, and `--drain-wait-sec` allows 86400 seconds, or 24 hours. These caps keep timeouts inside the runtime's 32-bit timer ceiling of roughly 24.85 days. `--session-stop-grace-sec` and `--post-session-hook-timeout-sec` have no cap.

Exceeding a cap with a flag makes startup fail with an error. An oversized environment variable is not rejected; the runner clamps it to the timer ceiling.